The Transcript category in Enterprise Frontier Safeguards (EFS, in beta) exists for your team to read. Each Transcript is a readable copy of a prompt and its response, and it can be kept in customer-owned storage, a bucket in your own cloud account. Sealed Safety Data holds prompts and responses too, but it is encrypted in Anthropic's format, so it is not the category to open for reading.